**I'm a new engineering manager and I honestly can't tell what's slowing our delivery down. Does Anthropic suggest a way to work that out?**

Yes. Anthropic's on-demand webinar "From Claude Code to an AI-native SDLC" (SDLC meaning software development lifecycle) teaches how to find an engineering organization's real bottleneck by mapping one change from idea to production. The exercise follows a single change along its whole route. The webinar starts from the observation that faster code written with Claude Code still waits on review queues, change boards and release windows. Anthropic's Applied AI team presents this mapping as part of the session on the path it follows with enterprise engineering organizations.